Every receipt at a small tea shop is to carry a fresh three-line poem, and the owner's nephew is wiring Claude into the Go till software. He wants the smallest request that will start a reply flowing, without hand-building JSON.

In the Claude API Go SDK, that request is an `anthropic.MessageNewParams` with three fields filled in:

```go
params := anthropic.MessageNewParams{
    Model:     "claude-opus-5-6",
    MaxTokens: 64000,
    Messages: []anthropic.MessageParam{
        anthropic.NewUserMessage(anthropic.NewTextBlock("Write a haiku")),
    },
}
stream := client.Messages.NewStreaming(context.Background(), params)
defer stream.Close()
```

`Model` is written as a plain string, `"claude-opus-5-6"`. `MaxTokens` is set to 64000. `Messages` is a slice of `anthropic.MessageParam`, with the prompt wrapped first by `anthropic.NewTextBlock` and then by `anthropic.NewUserMessage`. From there the till loops on `stream.Next()`, reads `stream.Current()`, and checks `stream.Err()` afterwards.